A server author who wants to tell MCP clients more about a tool than its name, description and input schema can add an optional object to the tool's definition. In the Model Context Protocol specification dated 2026-07-28, that object goes in the `annotations` field of `Tool`, and its type is `ToolAnnotations`. The field may be omitted. What it contains amounts to hints for clients, with no guarantee that they match the tool's real behavior.

```ts
annotations?: ToolAnnotations;
```